# Troubleshooting: failures from Validate Plugin Marketplace Archive

This entry covers `POST /v1/organizations/plugin_marketplaces/validate_archive` in the Claude API, which tests whether a zipped plugin marketplace (a directory with a `marketplace.json` that declares plugins) would synchronize into claude.ai. The endpoint serves Claude Enterprise organizations only, excluding those with HIPAA readiness enabled, and is closed to Claude Platform (Claude Console) organizations.

**The status is 400 or 403 and you want the specific cause.** Two error codes are particular to this endpoint:

| Code | HTTP status |
|---|---|
| `unsupported_charset` | 400 |
| `sandbox_egress_restricted` | 403 |

Look for the code in the response body, at `error.details.error_code`.

**The request failed, but neither code appears.** Those two codes are not the full set of failures. Like every method in the Claude API, this one can answer with the general HTTP errors. The upload rules matter too: a part without a filename, a second `archive` part or any other form field gives a 400, and an archive above 32 MB gives a 413.

**The status is 200, yet the marketplace did not pass.** That is normal behavior. An archive that cannot be read as a marketplace is reported, not refused, so the verdict is in the `valid` field. Here is an excerpt of a sample report:

```json
{
  "manifest_error_code": "marketplace_sync_manifest_not_found",
  "total_plugin_count": 0,
  "valid": false
}
```

`manifest_error_code` is the stable identifier for `manifest_error`, which is set when nothing could be validated. `total_plugin_count` is 0 when `marketplace.json` could not be read. `marketplace_sync_manifest_not_found` is not one of the codes to retry later, so it usually means something to fix, and the text in `manifest_error` describes what.